**Calling List Skills with curl on the Claude API**

List Skills (`GET /v1/skills`, beta) is reached on the Claude API at `https://api.anthropic.com/v1/skills`. The curl command sends two headers: `anthropic-version` with the value `2026-10-21`, and `Authorization` with a bearer token read from the `ANTHROPIC_API_KEY` environment variable. With no query parameters, it returns a page of skills at the default size of 20.

```bash
curl https://api.anthropic.com/v1/skills \
    -H 'anthropic-version: 2026-10-21' \
    -H "Authorization: Bearer $ANTHROPIC_API_KEY"
```